**The four steps of Claude Code's Explore, Plan, Code, and Commit workflow**

Each step of the Explore, Plan, Code, and Commit workflow in Claude Code has its own job:

- **Explore** gives Claude the relevant context it needs for the project.
- **Plan** creates a plan of action, which Claude uses to measure success.
- **Code** is the back and forth between the user and Claude before they settle on the final outcome.
- **Commit** covers reviewing and pushing the code, so that work on the next feature can start.